**Why do the Claude API's remaining-token headers never match my exact count, and why isn't reset a number?**

*I tried subtracting usage from `anthropic-ratelimit-input-tokens-remaining` and it's always a little off. Parsing the `-reset` header as seconds also fails.*

One source of mismatch is rounding. Every token `-remaining` header, including the input, output, combined and Priority Tier ones, is rounded to the nearest thousand, so treat those values as approximate.

The `-reset` headers, such as `anthropic-ratelimit-input-tokens-reset`, don't hold a countdown. Each holds a time in RFC 3339 format that marks when the limit is fully replenished, so parse it as a timestamp. The header that does carry a number of seconds is `retry-after`, which tells you how long to wait before retrying and isn't present on every 429.